# How to Research Custom PINs for the Zoom Cobrowse SDK

Co-browsing sessions in the Zoom Cobrowse SDK are shared through a PIN. BYOP, short for Bring Your Own PIN, is the mode for using custom PIN codes. The steps below follow `zoom-cobrowse-sdk`, a reference skill in the partner-built Zoom plugin for Claude, published in the anthropics/knowledge-work-plugins repository on GitHub.

1. **Open the BYOP example.** The skill's first pointer for custom PIN codes is `examples/byop-custom-pin.md`. It recommends that same file for integrating with npm instead of the CDN.

2. **Read about `enable_byop`.** The second pointer leads to the `enable_byop` part of the JWT authentication guide, `concepts/jwt-authentication.md`.

3. **Learn the four PIN errors.** Two have START in their names: 1009 is SESSION_START_PIN_REQUIRED and 1010 is SESSION_START_PIN_CONFLICT. One has JOIN in its name, SESSION_JOIN_PIN_NOT_FOUND, numbered 1006. The fourth, 1008, is SESSION_PIN_INVALID_FORMAT.

4. **Tell PIN errors from the other categories.** The skill uses four groups in all. Besides the PIN group (1006, 1008, 1009, 1010), it lists session errors (1001, 1002, 1004, 1011, 1012, 1013, 1015, 1016, 1017), auth errors (2001) and service errors (9999). A 1011, for instance, directly follows the last PIN code but counts as a session error.

5. **Know the two codes outside the 1000 range.** TOKEN_INVALID, code 2001, is the skill's only auth error. UNDEFINED, code 9999, is its only service error.

Each of these codes has a linked entry in `troubleshooting/error-codes.md`.